# Recipe: releasing idle subagent threads in a long-lived session

A coordinator agent in Claude Managed Agents (beta) that delegates all day accumulates child threads. A session allows at most 25 of them, and a thread that has gone idle keeps its place until someone archives it. Advisor threads and the threads of a dynamic workflow run are exempt, so archiving those gains no room.

The fields of the `SessionThread` object identify the candidates:

- `parent_thread_id` is null for the primary thread, which appears in the list and is not a child.
- `workflow_run_id` is null except on a workflow run's threads.
- `status` is `running`, `idle`, `rescheduling` or `terminated`.
- `archived_at` records archiving. The object also carries `id`, `agent` and optional `stats` and `usage`.

This Python SDK function archives idle children, sparing the ids in `keep`:

```python
def release_idle(client, session_id, keep):
    for t in client.beta.sessions.threads.list(session_id):
        exempt = t.workflow_run_id is not None or getattr(t.agent, "type", None) == "advisor"
        if t.parent_thread_id is None or exempt or t.id in keep:
            continue
        if t.status == "idle" and t.archived_at is None:
            client.beta.sessions.threads.archive(t.id, session_id=session_id)
```

Over HTTP, the two calls are `GET /v1/sessions/{sid}/threads` and `POST /v1/sessions/{sid}/threads/{tid}/archive`. A single thread can be rechecked with `GET /v1/sessions/{sid}/threads/{tid}`, which is `client.beta.sessions.threads.retrieve(thread_id, session_id=...)`.

The function tests each thread's own `status` because the session's status is an aggregate. Whenever any thread is `running`, `session.status` is `running` too, which says nothing about how many other threads sit idle.

Fill `keep` with subagents that may get follow-ups. Threads are persistent and retain their earlier turns, while archiving is one of the reasons a thread terminates.